**Measuring a Ticket Classifier: Accuracy and Cost on the Claude API**

A ticket classifier reads a customer support request and assigns an intent, a label such as `Order Tracking` or `Refund/Exchange`. When Claude performs this task, reading the prompt reveals little about how well it will work. Good evidence comes from deployment in a test production setting combined with evaluations. Testing and optimization are often needed before a prompt is production ready, and the verdict rests on success criteria and thresholds fixed beforehand.

An evaluation requires test cases, each pairing a ticket with its actual intent. Anthropic's example evaluation for ticket routing tracks two key metrics: accuracy and cost per classification. An application with other priorities might need to assess Claude on further axes.

**Accuracy.** In Python, the classifier gains a second argument and becomes `classify_support_request(ticket_contents, actual_intent)`. After it extracts Claude's predicted `intent` from the response, it compares the two labels:

```python
correct = actual_intent.strip() == intent.strip()
```

The `.strip()` calls remove leading and trailing whitespace from both strings, and what remains must be identical for `correct` to be `True`.

**Cost.** The `message` object returned by `client.messages.create()` in the Python SDK carries token statistics:

```python
usage = message.usage
```

These statistics report how many input tokens and output tokens the API call consumed, and cost per classification is calculated from those counts.

**Return values.** The function ends by handing back everything needed for both metrics:

```python
return summary, intent, correct, usage
```

Here `summary` is Claude's one-sentence summary of the ticket. Across a test set, the `correct` values yield accuracy and the `usage` values yield cost.